**Project tags apply from the time of usage**

Project tags, labels such as `cost_code` = `CC-4410` on a claude.ai project, attach to usage according to the value the project held when that usage occurred. Setting, changing or removing a tag doesn't move earlier usage in Usage and Cost Analytics API reports. For chargeback, that means the tag belongs on the project before anyone begins work in it. Reporting by project tag is in beta, for Claude Enterprise organizations with access to project tags.